The agent toolset in Claude Managed Agents (beta) is where `web_search` and `web_fetch` get their own controls. Setting `enabled: false` on one of them switches that tool off. Keeping it on while narrowing its reach uses `allowed_domains` or `blocked_domains`, configured separately for each tool. These controls work in both environment types, self-hosted included, even though a self-hosted environment does not itself limit the two web tools.